**The Messages API path in Claude Commerce Agents**

The Messages API path is the reference loop in Anthropic's `anthropics/commerce-agents` repository, and the example verticals are host applications built around it. A host constructs a `ShoppingAgent` from a backend, a skills directory and a `ShoppingAgentConfig`, then iterates over the events of each turn. The example hosts receive the session id in an `X-Session-Id` header.

```python
from pathlib import Path

from shopping_agent import ShoppingAgentConfig
from shopping_agent_runtime import ShoppingAgent

agent = ShoppingAgent(backend=your_backend, skills_dir=Path("shopping-agent/skills"),
                      config=ShoppingAgentConfig(brand_name="Your Store"))
async for event in agent.stream_turn(messages, session, state):
    ...
```